**Encoding special characters in project tags**

*Our project tag values include things like "R&D team". I figured I should URL-encode them everywhere, including before passing them to the SDK. Right?*

Only half right. For the Usage and Cost Analytics API's project tag beta (header `analytics-usage-cost-2026-08-24`), you encode only in a URL that you write yourself. There, URL-encode any value with spaces or other special characters, such as `+` or `&`. For a key named `team`, your value becomes:

```
tags[claude_project][team][]=R%26D%20team
```

In a key, URL-encode a `+` or `=`.

The SDK and the `ant` CLI encode both keys and values for you. With those tools, pass the plain text `R&D team` and skip your own encoding step.